The `/ai-governance-legal:customize` skill, in Anthropic's claude-for-legal repository, describes what happens after a new entry is added to the use case registry, the profile's list of approved, conditional and never use cases. The `/use-case-triage` skill matches against the entry on its next run. AI impact assessments (AIAs) that already exist are not rewritten, so the user has to re-run them to see the new posture reflected.